The Adobe Workfront plugin for Claude lists 24 tools in the Claude marketplace, and their names fall into two groups by prefix. Twenty of them begin with `approvals_`, such as `approvals_get_approval_info` and `approvals_list_templates`. The other four begin with `planning_`, such as `planning_get_workspace`. Approval tools therefore make up the larger group of the two.